**I thought the table schema was the only database information worth giving Claude for SQL generation. Is there any reason to include actual records?**

There can be. The Claude Cookbook guide "Text to SQL with Claude" (September 23, 2024) names this as another prompting technique that may be worth exploring: include a few rows of real data in the prompt itself, in addition to the database's schema. The rows supplement the schema and do not replace it.

The schema text in the guide's prompts lists only table names, column names and types, such as `hire_date (DATE)` or `location (TEXT)`. Sample rows may give the model more context about the data's structure and content. The guide, whose Python code uses `claude-sonnet-5-5`, words the benefit as a possibility, so it is something to try on your own database and not a guaranteed gain.